**Health statuses in `claude mcp list`**

`claude mcp list` prints the MCP (Model Context Protocol) servers configured in Claude Code and places a health status beside each one. Examples include `✔ Connected`, `! Needs authentication`, and `✘ Failed to connect`.

```bash
claude mcp list
```

A failure status applies to the individual server it appears next to: Claude Code couldn't connect to that server. It does not indicate that the list command itself failed.